Sofia changed a database migration, and now her pull request is stopped by a message that quotes a team rule she didn't write. She has tried guessing at what it wants with small commits, and the message hasn't moved.

The message is the title of the **Claude Approvals** check. When it reads **Held by** followed by a rule's purpose in quotes, or **Held by a policy rule**, a rule in the Claude Approvals policy is holding the pull request.

Instead of guessing, Sofia should open the check's summary to see which rule is involved, ask whoever maintains the policy file what that rule needs, and then push a fix. The policy file is `.claude/approvals.yml`, and she can find its maintainer by seeing who last changed it on the default branch.